A `CLAUDE_CODE_PROCESS_WRAPPER` launcher script (Claude Code v2.1.208 or later, ignored on Windows) must not read standard input. A command that reads it before the `exec`, such as a password prompt, can wait for input that never comes and leave the session stuck. It can also take input meant for Claude Code, and the session can then run without that input and report no error. Redirect such a command's input from `/dev/null`. Here `/opt/corp/setup` stands for your own setup program:

```bash
#!/bin/sh
/opt/corp/setup < /dev/null
exec "$@"
```